# Reference card: permission policies and their defaults

Each tool in Claude Managed Agents (beta) can carry a `permission_policy` (Java and PHP: `permissionPolicy`; C# and Go: `PermissionPolicy`). It tells the server what to do with a call.

| Policy | Server action |
| --- | --- |
| `always_allow` | Allows the call |
| `always_ask` | Holds the call for your approval |
| `auto` | Evaluates the call |

Most tools should use `auto`. Choose `always_ask` when a tool's changes outside the sandbox cannot be undone, or when relayed end-user text or text in a tool result should not be enough to trigger it.

**Built-in tools.** The agent toolset starts at `always_allow`, so every call runs with no approval. Keep that for `read`, `glob` and `grep`, which read sandbox files and alter nothing. Move `bash`, `write` and `edit` to `auto`, or to `always_ask` for irreversible outside changes. If you relay end-user text, `bash` needs `always_ask`.

```python
tools = [
    {
        "type": "agent_toolset_20260401",
        "default_config": {
            "enabled": False,
            "permission_policy": {"type": "always_ask"},
        },
        "configs": [
            {"name": "grep", "enabled": True,
             "permission_policy": {"type": "always_allow"}},
            {"name": "edit", "enabled": True,
             "permission_policy": {"type": "auto"}},
        ],
    },
]
```

**Custom tools.** These also default to `always_allow`, meaning each call reaches your application unchecked. Set `auto`, or `always_ask` if the effects are irreversible or relayed end-user text alone should not run the tool. Your application executes these tools, so it must run only allowed calls.

**MCP tools.** Give each tool `auto` in the toolset's `configs`, with `always_ask` for a data-changing tool whose outside changes you cannot reverse. Put `always_ask` in `default_config`, so a tool with no policy of its own, including one the MCP server adds later, waits for approval.